Six values are valid for `group_type`, the optional query parameter that restricts a list response in Claude Platform's Rate Limits API to one category of limits: `model_group`, `batch`, `token_count`, `files`, `skills`, and `web_search`. The organization list endpoint and the workspace list endpoint both accept it. Three of the values, `token_count`, `files`, and `skills`, yield an empty `data` list. In the Anthropic Python SDK:

```python
client = anthropic.Anthropic()

rate_limits = client.organization.rate_limits.list(group_type="web_search")
```